**Security review of our GitHub-to-Claude federation rule: what should I look for?**

Check three things in the `match` argument of the Admin API's `federation.rules.create` call, shown here in Python:

```python
match={"audience": "https://api.anthropic.com",
       "claims": {"repository_id": "<repo-id>", "repository_owner_id": "<owner-id>",
                  "ref": "refs/heads/main", "event_name": "push"}},
```

First, the rule should match claims like these and avoid `subject_prefix`. GitHub writes the token's subject (`sub`) in several formats.

Second, `event_name` should be present. People outside your project can start some other events on main, so a rule that pins only `ref` is unsafe.

Third, confirm that main is protected in GitHub. Every job started by a push to main satisfies this rule, whichever job it is.